A dependency elsewhere in a Java build can be the reason that Anthropic Java SDK tracing doesn't work. The visible effect is either a registered tracer provider that gets no spans from the SDK, or requests that reach the Claude API without trace context. In both cases, some other dependency has set an OpenTelemetry library to a version older than 1.57.0. Raise it to 1.57.0 or anything later. The library to upgrade is `opentelemetry-api`.